Anthropic can put transcripts into a customer-held Amazon S3 bucket and later remove them for good through a role that has no ability to read them back. In the Enterprise Frontier Safeguards (EFS) CloudFormation template for Claude Platform, that role covers writing, listing and permanent deletion under `transcripts/`, and reading is excluded. The template calls the resource `TranscriptsRole` and gives it the IAM name `anthropic-efs-${RoleDigest}-transcripts`, with the `${RoleDigest}` placeholder replaced when the template is deployed.